Every morning Kofi, a property manager, strips the cheery opening line from the replies that Claude drafts for tenants. He expects Claude to notice the pattern and is searching for proof that it has.

The relevant feature in Claude for Outlook is learning draft preferences from the user's edits to drafts, and it is off unless Anthropic turns it on.

While it is on, the add-in does three things. It saves the user's edits to drafts on the device, sends them to the model endpoint to build the draft preferences, and adds a summary of those preferences to the Instructions field in Settings. That field is where Kofi can look for the result. He can also write the preference into the Instructions field himself, since every Outlook chat request includes that field.